**Q: We're moving a script from an Admin API key to an access token. Does the Python code that fetches our Claude organization's name need rewriting?**

The code stays the same, and only the environment changes. The default client reads an Admin API key (it starts with `sk-ant-admin...`) from `ANTHROPIC_API_KEY`, or an access token with the `org:admin` scope from `ANTHROPIC_AUTH_TOKEN`. Either credential works here:

```python
client = anthropic.Anthropic()

organization = client.organization.retrieve()

print(f"id: {organization.id}")
print(f"name: {organization.name}")
```

The call returns the organization that your credential belongs to. While migrating, remember that the SDK sends the API key if both variables are set, so a successful run may still be using the old key. Unset `ANTHROPIC_API_KEY` to be sure the Claude Admin API receives the token.